**Q: Which Canva calls does the small-business plugin use to make a doc?**

Under the `canva` output preference in Anthropic's small-business plugin, a skill creates a Canva Doc through the Canva connector in two calls:

1. `generate-design`, with design type `doc`, verbatim on and the full content in the query. This returns candidates, not a design.
2. `create-design-from-candidate` on the first candidate. This returns the design id and link, which are handed back to the owner.

Where the connector offers `create-design`, the skill uses it in place of that pair. If Canva is not connected on that run, the skill says so and falls back to the visual artifact, the house-style HTML page, without blocking the deliverable.